**Troubleshooting: prompts are missing from Anthropic SDK spans despite the environment variable**

*Symptom.* A Python service has `ANTHROPIC_OPEN_TELEMETRY_TRACES_CONTENT_MODE=content` in its environment, yet the OpenTelemetry spans from the Anthropic SDK hold no prompts or responses. Here `provider` is the service's tracer provider, the object that creates spans and passes them to an exporter, and the client is built this way:

```python
client = Anthropic(open_telemetry={"tracer_provider": provider})
```

*Cause.* Supplying `open_telemetry` to the client overrides that option's `ANTHROPIC_OPEN_TELEMETRY*` environment variables all at once, nested keys included. A nested key missing from the dictionary takes its default value, even when its variable is set. The dictionary above omits `traces.content_mode`, whose default is `metadata_only`, so prompts and responses are left out.

*Fix.* Name both settings in code:

```python
client = Anthropic(
    open_telemetry={"tracer_provider": provider, "traces": {"content_mode": "content"}}
)
```

This client sends spans to `provider` and records the conversation content.

*Check the content limit too.* The same rule affects `ANTHROPIC_OPEN_TELEMETRY_TRACES_MAX_CONTENT_BYTES`, which changes how much content each span may carry. With `open_telemetry` passed and `traces.max_content_bytes` absent, the limit returns to its default of 0.75 MB. Put `max_content_bytes` under `traces` if you need another value.

*Other languages.* The override applies to `openTelemetry` in TypeScript, Java and PHP, `OpenTelemetry` in C#, the `option.With…()` options in Go, and `.open_telemetry()` in Rust. The content mode key is `traces.contentMode` in TypeScript, Java and PHP, `Traces.ContentMode` in C#, `option.WithOpenTelemetryTracesContentMode()` in Go and `Traces::content_mode()` in Rust.